Server-side compaction is what to use in place of an application-side prune on Claude models with preserved thinking, a group that includes Claude Haiku 5.5, Claude Sonnet 5.5, Claude Opus 5.5 and Claude Fable 5.2. A prune is application code that rewrites earlier tool results to shorten them. On these models, editing an earlier turn invalidates the thinking blocks that already follow it, and the request can get a 400 error. Server-side compaction does not count as rewriting a tool result, and neither does server-side context editing.